The beta header `managed-agents-2026-04-01` belongs to Claude Managed Agents tools, which are in beta on the Claude API, Claude Platform on AWS and Amazon Bedrock. Bedrock lacks the web fetch and web search tools. Among the supported models are `claude-opus-5-6`, `claude-sonnet-5-6`, `claude-haiku-5-5`, `claude-fable-5-2` and `claude-mythos-5-2`. Support also covers `claude-opus-4-8`, `claude-sonnet-4-6`, `claude-haiku-4-5-20251001` and `claude-opus-4-5-20251101`.